**Data sources in the business-pulse skill**

Anthropic's small-business plugin, kept in the GitHub repository anthropics/knowledge-work-plugins, includes a skill called business-pulse. It produces a one-page snapshot of a small business, called a pulse, from data pulled through connectors, which are links between Claude and the owner's other tools.

For a business that sells online, the skill can read from Shopify. It pulls three things there: orders, revenue and fulfillment status. The stated purpose is that a commerce business "sees its actual day in the pulse."

Accounting data comes from a ledger. Five ledgers can feed the Cash & Finance part of the pulse: MYOB, NetSuite, QuickBooks, Xero and Zoho Books. The skill treats them as peers and points to a shared file, `../../shared/connector-neutrality.md`, on that point. When a business has two ledgers connected, the owner names one of them as the source of record for totals.

No particular set of tools is required. The pulse is built from whatever is connected, and it degrades gracefully when connectors are missing. In the skill's words, "one connector gives a partial pulse, the full stack gives the full picture." An owner with only a ledger connected therefore still gets a pulse, although a partial one. Adding Shopify to that setup brings orders, revenue and fulfillment status into the same page.